**Choosing a different model for part of a run (Python SDK)**

Agents that a workflow defines inline can't have a model of their own in the Claude Managed Agents beta; they take the model of the agent the session runs. To assign some of a run's work to another model, create that agent ahead of time and list it:

```python
reader = client.beta.agents.create(
    name="reader",
    model="claude-haiku-5-5",
)

lead_agent = client.beta.agents.create(
    name="lead",
    model="claude-opus-5-6",
    multiagent={
        "type": "multiagent_20261001",
        "workflows": {
            "type": "enabled",
            "predefined_agents": [{"type": "agent", "id": reader.id}],
        },
    },
)
```

The list is `workflows.predefined_agents`, and leaving it empty means all of the run's agents are inline. Amazon Bedrock doesn't accept this `multiagent` type.